**Keeping a RAG run's overall scores on disk**

After evaluating a retrieval augmented generation pipeline, the headline numbers can be preserved as one small labeled JSON object. The Python notebook in Anthropic's Claude Cookbook RAG guide (July 2, 2024) does this for Level 2, the stage that adds chunk summaries to the embeddings. The object has six keys, and the `name` value identifies the run as "Summary Indexing"; `average_mrr` holds the Mean Reciprocal Rank.

```python
results = {
    "name": "Summary Indexing",
    "average_precision": avg_precision,
    "average_recall": avg_recall,
    "average_f1": f1,
    "average_mrr": avg_mrr,
    "end_to_end_accuracy": e2e_accuracy,
}
with open("evaluation/json_results/evaluation_results_level_two.json", "w") as f:
    json.dump(results, f, indent=2)
```

The destination is `evaluation_results_level_two.json` under `evaluation/json_results`.